**How does auth work for Claude Managed Agents on Amazon Bedrock? I was about to generate a Bedrock bearer token.**

Skip the token. Claude Managed Agents, in beta on Amazon Bedrock, expects requests signed with AWS credentials, and you should use an IAM role's credentials for that. The bearer tokens used with Claude in Amazon Bedrock (`bedrock-mantle`) don't work with Claude Managed Agents.

Check your environment too. If `AWS_BEARER_TOKEN_BEDROCK` is set, unset it so that the SDK client signs your requests with your AWS credentials:

```bash
unset AWS_BEARER_TOKEN_BEDROCK
```

The client then finds the role's credentials through the default AWS credential chain.